Self-hosted sandboxes suit Claude Managed Agents (beta) workloads on data that can't leave your network, since the agent's files and processes stay on the worker you run. The protection has a limit. Anything a tool returns to the model is sent to the Managed Agents service, so the output of a tool call leaves your network even though the underlying files stay put.